A developer building an internal provisioning form for a furniture manufacturer posts a team's add-on list together with new instructions in one request. Every attempt comes back as `400`.

Update Bundle Plugins, part of the Claude Tag API (beta, Claude Enterprise organizations only), takes a single body field, `plugin_ids`. Any other field returns `400`. Instructions for a Bundle, the package of access and guidance attached to Slack channels or workspaces, go to Update Bundle in a separate request.

What you put in the JSON body decides the result:

| `plugin_ids` | Effect on the list |
| --- | --- |
| List of IDs | Replaced, with repeats ignored |
| Empty list or `null` | Cleared |
| Omitted | Unchanged |

The form should omit the field when the user hasn't touched it, because a blank field serialized as `null` wipes the plugins.